Nothing needs refreshing when an MCP server simply accepts one fixed bearer token, such as a personal access token or API key. For a Claude Managed Agents (beta) vault, the credential then consists of the server URL and the token, as this Python SDK call shows:

```python
client.beta.vaults.credentials.create(
    vault_id=vault.id,
    display_name="Linear API key",
    auth={
        "type": "static_bearer",
        "mcp_server_url": "https://mcp.linear.app/mcp",
        "token": "lin_api_your_linear_key",
    },
)
```

The credential type to pick for these servers is `static_bearer`.